An `enrich_partial` hook makes an anthropics/commerce-agents component render while its arguments arrive. The request marks the tool `eager_input_streaming` (`with_eager_input` in `commerce_common/prompt_assembly.py`). The orchestrator parses the buffer with `parse_partial_json`, leaving out a string still being written along with its key, calls `enrich_partial`, and yields `ui_partial` whenever `partial_signature` changes, or on every visible change with `eager_partial_frames` on the config. The final `ui` event has the same `stream_id` and replaces the partial. Input that streams as non-JSON text returns to the model as an error result, and the round goes on.